**Q: Is there a listener or interceptor I can register on the Java tool runner to rewrite tool exceptions centrally?**

No. Intercepting tool errors before they are sent to Claude is not currently supported in the Java SDK. Its tool runner, a beta helper that executes tools when Claude calls them, catches whatever exception a tool's function throws and automatically converts it into a tool result with `is_error: true`. That result carries the exception's message, without the full stack trace.

The place to take control is the function itself: catch the exception there and return content of your own for Claude to read. Put your logging in the same catch block, because the Java SDK doesn't log a failed tool.